**Fetching one thread by its ID**

A support engineer named Tomasz gets a ticket from a colleague about an agent run that looked odd. The ticket quotes two identifiers, one for the session and one for a particular strand inside it. Tomasz wants the record for that one strand and nothing else.

In Anthropic's beta Managed Agents API for Amazon Bedrock, that strand is a session thread, and the Get Session Thread endpoint retrieves a single one:

```http
GET /anthropic/v1/sessions/{session_id}/threads/{thread_id}
```

Both identifiers are part of the path, since a thread is addressed under its session. Tomasz puts the session's ID in `{session_id}` and the thread's ID in `{thread_id}`, then sends a `GET`. Leaving off the final `/{thread_id}` segment would give him a different endpoint, List Session Threads, which lists the session's threads instead of returning the one named in the ticket.